**Sharing one helper script across several MCP servers in Claude Desktop**

An administrator of a third-party Claude Desktop deployment who wants one helper script behind several MCP servers can pass arguments to it from each `managedMcpServers` entry. Since v3.6556.1 (2026-10-22), arguments for `headersHelper` go in `headersHelperArgs`, and arguments for `envHelper` go in `envHelperArgs`. A repeated approval request after that update had a related cause. When a bootstrap server delivers a remote connector that has a helper script, the approval prompt began naming the destination of the helper's output, and it reappears if that destination changes. Earlier approvals of such connectors had to be given one more time.